A tester has been told that the agent finished writing code for her GitHub issue, and she wants a link that she can click. She also wonders what creates the cloud resources for the generated app.

In the archived anthropics/riv2025-long-horizon-coding-agent-demo repository, the AWS re:Invent 2025 demo, both follow from a git push. The agent pushes its work to the `agent-runtime` branch, and that push triggers two GitHub Actions workflows.

`deploy-preview.yml` builds the generated app, deploys it to S3 and CloudFront, and posts the resulting preview URL to the issue, which is where the tester finds her link. `deploy-infrastructure.yml` runs a CDK deploy and writes `deploy-state` to SSM, the AWS Parameter Store that the project uses for state coordination. The full parameter name is `/claude-code/infra/deploy-state`.